A base64 `image` block is the form each picture from a Model Context Protocol (MCP) tool takes in responses from the MCP connector (beta, `mcp-client-2026-11-21`) in the Claude Messages API. It sits in the `content` array of the tool's `mcp_tool_result` block, and `text` blocks may appear alongside it:

```json
{
  "type": "image",
  "source": {
    "type": "base64",
    "media_type": "image/png",
    "data": "iVBORw0KGgoAAAANSUhEUgAA..."
  }
}
```

The result isn't guaranteed to be first in the response, since `mcp_tool_listing` blocks, which record a server's tool list, can come before it. Locate it by matching on `type`.